A support lead named Tomás hears that requests to a particular website behave differently in some Claude Tag sessions than he expected. He asks which object decides whether such a request goes through.

In Claude Tag, one object to inspect is the Bundle Domain. Despite its name, it is more than a hostname: a Bundle Domain is a network rule of a Bundle, and it either allows or blocks requests in the sessions that can use that Bundle. Its reach is therefore tied to the Bundle it belongs to.

To read a given rule, Tomás or his administrator can call the Claude API's beta Get Bundle Domain endpoint, `GET /v1/organizations/claude_tag/bundles/{bundle_id}/domains/{domain_id}`. The example response for that endpoint shows a rule whose `action` is `{"type": "allow"}` and whose `match` lists the host `example.com`.